**Capping how long federated assertions may live**

Forty-nine hours, or 176400 seconds, is the highest lifetime limit that a federation issuer in the Claude API can set for its assertions, and 1 second is the lowest. Lifetime here means the gap from the JWT's `iat` claim (issue time) to its `exp` claim (expiry time). Both claims have to be present, so a token lacking `iat` gets rejected. A federation issuer is a trusted external OIDC identity provider, and the Update Federation Issuer endpoint changes its cap through `max_jwt_lifetime_seconds`.